"Can we just restart the old connection with a new password?" asks the founder of a pet-boarding app, a day after the host linking Claude to the kennel-schedule tools was possibly breached.

For an MCP tunnel on Claude Platform, currently in research preview, recovery from a suspected compromise doesn't reuse the affected tunnel. That tunnel is archived, which invalidates its tunnel token and detaches its domain, and a fresh tunnel is re-provisioned to carry the service.

The cleanup also extends downstream. Any OAuth tokens that the affected MCP servers issued should be rotated, so the kennel-schedule server's tokens are replaced too. Before the fresh tunnel goes online, the team inspects proxy, cloudflared and MCP server logs for the suspected compromise window. Organizations on Claude Enterprise use that product's own response steps.